Priya is building a mock server to test her company's Rust admin service. She stubbed the edit routes as `PUT` and `PATCH` out of habit, and none of her client's edit calls match a route.

The Anthropic Rust SDK sends `POST` for these edits. Under `client.organization()`, the `update` methods for federation rules, service accounts, organization users, workspaces, workspace rate limits and workspace members all post to the resource's ID path. For instance, `client.organization().workspaces().update(...)` with `WorkspaceUpdateParams` sends `POST /v1/organizations/workspaces/{workspace_id}`, and `client.organization().users().update(...)` with `UserUpdateParams` sends `POST /v1/organizations/users/{user_id}`.

Each awaited `update` returns the resource's own type: `FederationRule`, `ServiceAccount`, `OrganizationUser`, `Workspace`, `WorkspaceRateLimit` or `WorkspaceMember`. Priya changes her stubs to `POST` routes that answer with the matching resource.